Running Python and Bash code in a sandboxed container and looking up cited information beyond the knowledge cutoff are two jobs that Anthropic's infrastructure can perform for a Claude API request. Each can raise the price above the token total. The lookup is handled by the web search tool, whose charge is counted per search performed. The sandboxed execution is handled by the code execution tool, which has separate usage-based rates. In both cases, the input and output tokens of the request are still billed.